**Context management for long-running Claude agents**

Context management means controlling how much conversation history fills a model's token context window. It matters for agents because tool-heavy workflows and long conversations consume that window quickly, so long-running agentic tasks often exceed context limits. Managing context also helps avoid performance degradation and context rot. The Claude Cookbook recipe "Automatic context compaction" (November 24, 2025) gives these reasons before showing one technique in the Anthropic Python SDK: compressing the history automatically when token usage passes a configurable threshold.